**I fixed the Okta attribute mapping for Claude yesterday. Won't the regular sync pick up the new emails by itself?**

It won't. After an attribute mapping change, an incremental sync does not update existing records, so you need a full re-sync. For Enterprise plans and Console organizations using SCIM provisioning, there are two ways to do it in Okta:

- To re-evaluate everyone assigned, click "Force Sync" in Provisioning → To App.
- To update specific people, go to Provisioning → Push Users, select the affected people, and choose Push Now.

Then check the Okta System Log (Reports → System Log) for provisioning errors. Verify that the updated email values appear in the provisioning logs before you ask people to retry their Claude login.